**Checklist: retiring a Slack workspace from Claude Tag**

Use this list when a workspace is being wound down and Claude Tag read-only mode is on. The mode limits manual changes in claude.ai and Slack. It is part of the Claude Tag API, a beta for Claude Enterprise organizations that uses the beta header `experimental-claude-tag-2026-10-21`.

1. **Find an organization owner, but don't expect their role to bypass anything.** A change that the mode refuses is refused for owners as well. You need the owner because an owner must turn the mode off.

2. **Don't script the disconnect.** Disconnecting a workspace or Enterprise Grid in claude.ai is refused while the mode is on, and the API can't perform it with the mode on or off. The owner turns read-only mode off first.

3. **Batch other changes of the same kind.** Attaching a Bundle (a set of access for Claude) to a group direct message and making a refused setting change on the Slack defaults, Claude Tag's **Slack** page in claude.ai, are also outside the API's reach and need the mode off.

4. **Warn people away from uninstalling Claude's Slack app as a shortcut.** The mode permits the uninstall, which can disconnect the workspace and delete that workspace's data.

5. **Know how single channels leave.** Removing a channel from Claude Tag by hand fails unless the channel has a setting that stops the API from removing it. Deleting the channel in Slack goes through and removes it from Claude Tag as well.

6. **Plan the replacement workspace.** With the mode on, an owner can still make a new workspace or Grid connection. If the replacement belongs to a Grid that is already connected, adding it by hand is refused; it gets set up automatically the first time someone uses Claude in it.